**Questions about the SDK thread helper and async tool results**

Message threads are a beta feature of Claude's Messages API in which the server holds the conversation briefly and each continue request sends only new messages. An application can set `thread` itself or use the SDK's thread helper. With async tools, two kinds of results matter: a *running result*, sent while a call is still in progress, and a *late result*, sent after the call completes.

**Will the helper rewrite my results when it replays a conversation?**
No. A replay resends the whole conversation in a new thread, and the helper's replay includes each running result or late result in the form you originally sent.

**My helper call raised an API error. Does the helper still hold the late result I passed?**
It does not. When a call to the helper fails before a response starts, whether from an API error or another failure, the helper drops the messages given to that call. Keep them in your own code and pass them again.

**The thread was used moments ago. Can a late result still be rejected?**
Yes. A continue request that carries a result can return a 404 with the code `thread_not_found` however fresh the thread is, so expect the possibility with each late result.

**I am leaving a response out of the conversation, and the async tools pattern has me change my last `user` message. How do I do that on a thread?**
A thread is append-only, and no later request can alter a message that was already sent. Make the edit in your own copy of the conversation, then replay that copy in a new thread.